`dialogExpiry`, the Claude Code setting for the deadline on dialogs such as those forwarded to a remote client, has a row in `/config` labeled **Dialog expiry**. Changing that row writes the key to user settings, the file `~/.claude/settings.json`. The row itself requires Claude Code v2.1.232 or later, although the key works from v2.1.224. Claude Code hides the row while managed settings or the `--settings` flag set the key.